**Decision Guide: Is Claude for Financial Advisors a Match, and on Which Plan?**

Claude for Financial Advisors is an Anthropic plugin that includes skills for advisory tasks. Three questions help an advisor or a firm sort out how it applies to them.

**Question 1: Is the task one that the skills cover?**

| If the work is... | The plugin's skills cover... |
|---|---|
| Getting ready for a meeting | Meeting prep |
| Reviewing a portfolio rebalance | Portfolio rebalance reviews |
| A brief on estate or tax matters | Estate and tax briefs |
| Following up once a meeting is over | Post-meeting follow-up |
| Reviewing for compliance | Compliance review |

Those five areas are the ones that Anthropic lists for the plugin's skills.

**Question 2: Is the user a registered investment adviser?**

If so, Anthropic recommends Enterprise plans. Its stated reason is recordkeeping: the audit logs on Enterprise plans support it. The announcement's wording is, "We recommend Enterprise plans for registered investment advisers, for the audit logs that support recordkeeping."

**Question 3: Where is the plugin found?**

The place to look is the plugin browser in Cowork.

For example, a registered investment adviser who wants help with meeting prep and estate and tax briefs would find both among the covered skills, would fall under the Enterprise recommendation, and would locate Claude for Financial Advisors in Cowork's plugin browser.